**How do Zoom's admin scopes divide up API Connector access? I mainly want to know where the private key calls sit.**

Getting the private key and updating it fall under different scopes. Both belong to the Conference Room Connector (CRC) group of Zoom's classic OAuth scopes, as listed in the Zoom plugin's `classic-scopes.md` reference.

`apiconnector:read:admin` allows an app to view all API Connector information. Its APIs are List API Connectors, Get an API Connector, and Get an API Connector's private key.

`apiconnector:write:admin` allows an app to view and manage all API Connector information. Its APIs are Create an API Connector, Update an API Connector, Delete an API Connector, and Update an API Connector's private key.